Copying fields straight from an MCP server's tool list can leave a gap: a tool that the server never described yields an empty or missing value. Claude Managed Agents (beta) does not allow that gap in a custom tool declaration, the entry on the agent for a tool that your own code runs. In Python, substituting the tool's name when no text exists closes it, as this line of the declaration dictionary does:

```python
"description": tool.description or tool.name,
```

The rule being met is that `description` is required and non-empty.